A library's cataloguing helper, written in Python, used to stop and wait for each summary, then overwrite its entire message list with the result. After the developer moved the summary request to a thread, that same overwrite began erasing book entries made during the wait.

Replacing the whole history is right for the regular compaction loop, which waits for the response. Background compaction, the Claude API beta (header `compact-2026-09-04`) where the conversation continues meanwhile, replaces only the messages the request held:

```python
def swap_in(history, summary, sent):
    if summary.stop_reason == "compaction":
        history[:sent] = [{"role": "assistant", "content": summary.content}]
```

Here `summary` is the compaction response and `sent` is `len(history)` as recorded when the request started. The slice covers the front of the list, so later entries remain after the compaction block. A response with another `stop_reason` leaves the history as it was.